The monitoring dashboard for a property-management assistant counts only non-200 responses as failures. It shows green, yet some of Claude's lookups for maintenance functions clearly aren't succeeding.

The assistant uses the Claude API's tool search tool, which finds deferred tools on demand. When a search fails during execution, the API still returns HTTP 200 and puts the error in the body:

```json
{
  "type": "tool_search_tool_result",
  "tool_use_id": "srvtoolu_01ABC123",
  "content": {
    "type": "tool_search_tool_result_error",
    "error_code": "invalid_tool_input",
    "error_message": "Invalid regular expression pattern: missing ) at position 1"
  }
}
```

To catch these, the dashboard should inspect each `tool_search_tool_result` block, check whether its `content` has type `tool_search_tool_result_error`, and log `error_code` and `error_message`. HTTP 400 errors are a different class: problems such as a missing tool definition, which prevent the API from processing the request.